**Q: My app needs current information, niche domain knowledge, and answers that point to their sources. What technique fits when building on Claude?**

Retrieval augmented generation (RAG) suits all three needs. It can be particularly useful for tasks that call for up-to-date information, domain-specific knowledge, or explicit citation of sources. In RAG, relevant material is retrieved from an external knowledge base at runtime and passed to the model together with the query.

Because the model gets access to information beyond its training data, it relies less on memorization, and the factual accuracy of the generated text improves. The responses are also better grounded in evidence. RAG is a general technique for language models and is not unique to Claude.